**Timeline of a reconciliation session with tres-recon-gaps**

A session with the tres-recon-gaps skill, from the TRES Finance plugin for Claude Code, moves through the stages below. Its subject is reconciliation gaps, the differences between ledger and on-chain balances.

**Stage 1: scope.** Claude confirms the target date and notes any assets to filter by.

**Stage 2: fetch.** The TRES Finance `reconciliation` query supplies `totalCount` and a list of results. Each result has `id`, `amount`, `calculatedBalance`, `state`, `status` and `gap`. It also has `belongsTo` (id, name, identifier), `asset` (key, identifier, symbol, platform), `pendingTransactionsCount` and `pendingTransactionsTotalAmount`.

**Stage 3: enrich.** Fiat values and on-chain balances are added to the gaps.

**Stage 4: display.** Claude renders a dark, financial-style HTML dashboard. Its sticky header shows the target date and a refresh timestamp badge. Five metric cards summarize the net fiat gap, the positive gap count, the negative gap count, the asset group count and the pending transaction count.

**Stage 5: copy.** In the last column of a row, the user clicks Plug (blue) or Auto-fill (purple). A prompt for that gap goes to the clipboard, and a toast reads "Prompt copied — paste it in the Claude chat to resolve this gap." No mutation has run at this point, since the page is display-only and makes no HTTP requests.

**Stage 6: paste and execute.** The user pastes the prompt into the chat, and Claude carries out the action. Every mutation happens here, in Claude.

**Stage 7: finish.** When the user is done, the workflow ends with a data collect.